**Why the External Storage health flag is not a monitor**

A bucket used as Anthropic External Storage can stop working while Terraform still shows `true` for its health. The flag reports one thing: whether the most recent recorded check on the bucket passed. For that reason it should not serve as a monitoring signal. The attribute in question is the read-only boolean `healthy`, found under `status.active`, `status.available` and `status.draining` on the Anthropic Terraform provider's `anthropic_beta_external_storage` resource.